A community theatre's props assistant got its own database table, with one row per action that Claude had requested, just so the client could pick up after a crash. The rows kept drifting out of step with the session.

The reference custom tool loop for Claude Managed Agents (beta namespace, Python 3.11+, `anthropic` 2.19.0+) keeps four collections in memory instead: `seen` holds processed event IDs, `calls` holds tool-use events by ID, `states` records `allow`, `deny` or `closed` per call, and `tasks` holds running asyncio tasks. The session's events fully determine the first three, so each connection wipes and refills them:

```python
sessions = AsyncAnthropic(max_retries=10).beta.sessions

seen.clear()
calls.clear()
states.clear()
async for event in sessions.events.list(session.id):
    track(event)  # fills seen, calls and states
```

`tasks` is not rebuilt from history. A tool that was running when the process died runs again, so the theatre's tools must be safe to repeat.